Advantage Solutions is scaling Claude Enterprise beyond its 150-person pilot to thousands of users across the company, according to Anthropic's case study. So far the rollout has expanded through marketing, communications and other functions. The retail solutions provider plans for it to continue through the end of 2026.